**Platform engineer here. Can a Managed Agents custom tool sit in front of an MCP server that's on our internal network?**

Yes, for sessions that run in a self-hosted sandbox. In that setup of Claude Managed Agents (beta), the environment worker can serve custom tools from the sandbox, and those tools can include ones that wrap an MCP server inside your network. The condition matters: serving custom tools through the environment worker is an option for sessions in a self-hosted sandbox. The wrapper is still a custom tool, so Claude emits the call and doesn't execute it, and the naming rules apply. A new custom tool name can't start with `mcp__`, even though MCP is behind it.